An event coordinator for a professional association is deciding whether an assistant can handle more than the first draft of her audience slides. She wants to know if it can also find her earlier decks, change them, preview them and pull up the answers afterward.

The Menti plugin by Mentimeter, listed in the Claude marketplace, provides eight tools:

- `create_presentation`
- `get_presentation`
- `get_presentation_results`
- `list_presentations`
- `list_themes`
- `modify_presentation`
- `modify_presentation_settings`
- `show_presentation_preview`

Going by the tool names, the set reaches past creation. It includes listing and retrieving presentations, modifying a presentation and its settings, listing themes, showing a preview and getting a presentation's results. Each of the coordinator's four questions has a tool named for it: `list_presentations`, `modify_presentation`, `show_presentation_preview` and `get_presentation_results`.